**A request to remove an MCP task can be refused**

Asking for a task to be removed does not guarantee removal in the experimental tasks feature from the Model Context Protocol's `2025-11-25` specification. The receiving side may turn the request down, may offer no deletion whatsoever, or may restrict it to particular statuses, for example only tasks that have reached a terminal status. Acceptance brings an expectation at SHOULD level: the task, its results and its metadata all go. SEP-1686 (Tasks, created 2025-10-20), kept as a historical record of the design, defines this behavior for the `tasks/delete` method.